List Connectors (`GET /v1/organizations/connectors`) returns an organization's Connectors, the remote MCP servers it has added for its members, with the most recently added first. A curl call to this Claude API endpoint looks like this:

```bash
curl https://api.anthropic.com/v1/organizations/connectors \
    -H 'anthropic-version: 2026-10-21' \
    -H 'anthropic-beta: ce-connectors-2026-09-16' \
    -H "Authorization: Bearer $ANTHROPIC_API_KEY"
```

The Connectors API is in beta and available to Claude Enterprise organizations only. It cannot be used by Claude Platform (Claude Console) organizations or by organizations with HIPAA readiness enabled.